**Q: How many internal data sources has Bristol Myers Squibb hooked up to Claude?**

Dozens, according to Anthropic's case study "Speeding up new medicine discovery," with thousands more under consideration. Bristol Myers Squibb (BMS) made these connections via MCP integrations, which link Claude to the company's internal data sources. The two figures describe different states: the dozens were already connected, while the thousands were only being considered. Both are separate from the 30 to 40 external medical records and claims databases that BMS subscribes to, which Claude also worked across.